The Working Session is the regular meeting of the MCP SDK Working Group, which coordinates the official Model Context Protocol (MCP) SDKs. It takes place biweekly, lasts 45 minutes, and covers release coordination, tier reviews, and cross-SDK design. The group's communication happens in the `#general-sdk-dev` Discord channel and in the SDK Working Group category of GitHub Discussions in the modelcontextprotocol/modelcontextprotocol repository.